Priya runs facilities operations for a chain of dental clinics, and every Friday the chief operating officer asks her how things are going. She has numbers in one place, worries in another and a to-do list in her head, and she wants one tidy document she can send upward.

The status-report skill covers this job. It belongs to the Operations plugin in Anthropic's GitHub repository anthropics/knowledge-work-plugins, and Priya invokes it with the slash command `/status-report`. The skill generates a polished status report for leadership or stakeholders that brings together KPIs (key performance indicators), risks and action items. Like the plugin's other commands, it works standalone when she provides context and details herself, and it can draw on more when tools are connected through MCP connectors.